**Four mistaken assumptions about migrating to Claude Managed Agents**

**"The whole loop has to be rewritten line for line."** Most of it goes away. Consider an agent that repeatedly calls `client.messages.create()` in Python (`client.Messages.New()` in Go, `POST /v1/messages` with curl), executes tool calls, and appends their results to the conversation. Claude Managed Agents replaces the bulk of that code.

**"The client still resends the conversation each turn."** Passing a history array back on every turn is how a Messages API loop works. A Managed Agents session stores the history server-side, and the client's job becomes sending events and receiving events.

**"Nothing is kept after the run ends."** Sessions are stateful resources, and a transcript persists until you delete it. The feature is also not eligible for zero data retention (ZDR), with the exception of self-hosted Managed Agents under Legacy ZDR.

**"It is a finished feature that migrates the same way everywhere."** Managed Agents is in beta and uses the header `managed-agents-2026-04-01`. The beta status holds on each platform that offers it:

- Claude API
- Amazon Bedrock
- Claude Platform on AWS
- Claude Models on Google Cloud (Anthropic managed)

Amazon Bedrock needs extra attention, because some of the standard migration guidance does not apply there as written. A team targeting Bedrock should start with the guidance written for that platform.